A tool used with the tool runner, the beta helper in the Claude SDKs that runs tools when Claude calls them, returns either a string or content blocks. Which form is available depends on the SDK's tool signature. Content blocks may be text, image, or document blocks, so a tool is able to return multimodal results. When the tool returns a string, that string becomes a single text content block.